**`networkPolicy.egress.mcpServers`: not under `gateway.config`**

`networkPolicy.egress.mcpServers` sits at the top level of the values for the Claude Enterprise MCP tunnel Helm chart, unlike the proxy settings, which go under `gateway.config`. If the chart's egress policy is on and you route an OAuth authorization server through the tunnel, that server needs an entry in this list. Check whether the list is empty first: its first entry ends the default rule that allows all pods in the release's namespace, so add your other servers in the same edit.